Claude Duet, the proactive agent Anthropic offers as a research preview powered by Opus 5.5, briefs its user every morning and drafts next steps. After that it goes quiet until something needs the user. Sent a message, Claude Duet can set up a meeting or build a dashboard, and it shares the result when it is done.